**What is held between SNOMED CT requests from Claude**

Neither query content nor personal data is held between requests by the connector that links Claude to the SNOMED CT clinical terminology. It sits in front of a configured Snowstorm instance and acts as a stateless proxy to it. The statement concerns the connector itself, which appears on the Claude marketplace as SNOMED CT Terminology.